**Q: What about the outcomes that aren't the main one? How many does the clinical-trial-protocol skill expect, and how do I handle testing several at once?**

Anthropic's clinical-trial-protocol skill, in the anthropics/healthcare repository, writes an analysis for each secondary endpoint and expects 2 to 5 of them. Each is analyzed in the Intent-to-Treat (ITT) population, meaning all randomized participants as randomized, using ANCOVA, logistic regression or Cox regression. The result is a mean difference, odds ratio or hazard ratio with a 95% confidence interval and p-value, presented in a table and figure.

For multiplicity, the protocol picks one of three strategies: hierarchical testing in a specified order, no adjustment with the results treated as exploratory, or Bonferroni/Holm adjustment.